**Project memory in Claude for Government**

Project memory, in Claude Desktop on Claude for Government, is a set of short notes that a project carries from one session to the next. Preferences and decisions are examples of what the notes hold. A project is the locally stored collection of instructions, links, and folder references that a user sets up, and Chat conversations inside a project can read that project's memory.